# How to bring a Windows fleet up to Claude Desktop v20.10192.0 (3P)

These steps cover Windows changes that Claude Desktop v20.10192.0 (2026-12-29) made for third-party (3P) deployments.

1. **Find the devices installed with the older Windows installer (.exe).** That release added tasks, without a shell, on those devices. New conversations there became tasks, so the setting that deleted them was `taskSessionRetentionDays` and no longer `chatSessionRetentionDays`. Check that the task value is the period you intend.

2. **Replace the cleanup script.** `Remove-ClaudeUserData.ps1` is the script for returned Windows devices. The new version also deleted third-party data where an earlier .exe install had been removed, as well as data that Claude Setup had put aside. Get the new script, and run it again on devices that had such an install.

3. **Decide how users sign in to remote connectors.** For remote entries in `managedMcpServers`, the release added two ways to skip the Connect press. With `oauth.autoConnect`, users were signed in by their Windows sign-in. With `oauth.enterpriseManaged`, the organization's identity provider, such as Okta, signed them in. Complete the entry before deploying it, because a connector whose entry lacked a setting that these options needed wasn't loaded.

4. **Review "Trust bootstrap-delivered settings" in Setup.** It became a menu with three choices: Not set, Trust, and Ask each user. If users should be asked, pick Ask each user and export the profile again.